**Q: What's a simple pattern for making a Python script wait until a Claude message batch is finished?**

Poll it, meaning ask for the status repeatedly with a pause between checks. The Claude Cookbook's batch processing tutorial (October 8, 2024) does this for the Message Batches API with the Python SDK's beta `retrieve` method:

```python
import time
import anthropic

client = anthropic.Anthropic()

def monitor_batch(batch_id, polling_interval=5):
    while True:
        batch_update = client.beta.messages.batches.retrieve(batch_id)
        if batch_update.processing_status == "ended":
            return batch_update
        time.sleep(polling_interval)
```

Every pass of the `while True` loop fetches the batch. When `processing_status` equals `"ended"`, the function returns the batch object. Otherwise it sleeps and tries again. The default gap is 5 seconds, and you can pass a different `polling_interval` to change it.